**Worked example: a first-grade lesson on magic-e**

Suppose a teacher using Claude for Teachers writes, "I teach in Ohio. I need a first-grade lesson on magic-e." The English language arts guidance of the `k12-lesson-plan-creation` skill would have Claude handle it as follows.

First comes state detection, which happens before any question is asked. "I teach in Ohio" is a state signal, just as a code such as TEKS, SOL, OAS or CA-CCSS would be. Claude stores the state, passes it as the jurisdiction when looking up the standard in the Learning Commons Knowledge Graph connector, and changes the default framework to match.

Next is scope. The request introduces a single pattern, so the lesson runs 30–40 minutes and covers a_e alone. Its sequence is a warm-up on the prerequisite sound, teaching the pattern, guided practice, independent practice and an exit ticket. Had the teacher named a category such as r-controlled vowels, the lesson would instead cover ar, or, and er/ir/ur as one sound.

The standard must match the skill. Children here decode and spell printed words, so the lesson cites the standard for phonics, the RF.3 family. A purely oral hearing or blending lesson would cite phonological awareness (e.g. RF.2), and one limited to oral identification could never carry a decode-words standard.

On the student page, words appear in big type that a child points to and reads, never as paragraph runs. In the Word path this is a `display: "large"` table. The list holds only a_e plus graphemes already taught, and each word is read aloud to confirm that every letter behaves as taught.

For the exit ticket, the child reads 3–4 target-pattern words aloud to the teacher, with one contrast word included, such as a short-a word. The teacher speaks any dictation words, which stay off the printed ticket.